**Q: I expected PR Steward's comments to come from an account called "PR Steward," but I can't find one on my pull request. Is it even commenting?**

Look for `claude[bot]` instead. On github.com, that is the name under which PR Steward posts its comments. `claude[bot]` is the account of the Claude GitHub App, whose page is at https://github.com/apps/claude.

PR Steward is the agent that addresses review feedback and attempts to fix failing checks and merge conflicts on pull requests you open, in repositories where it's on. To confirm that it started, find the `claude[bot]` comment headed **Claude PR Steward**, which it posts when it first starts on the pull request.